Three pieces have to be in place before a product can have its Claude usage paid for by its customers' own organizations. The customer's Claude organization must pay Anthropic directly. The product's back end must get tokens from an identity provider. The developer must also have an OAuth app that registers the product with Anthropic. These are the prerequisites for offering Linked billing, which Claude Platform OAuth powers as a beta feature.